**Test setup**, the check in the Claude Console's **Connect storage** dialog, covers only part of a customer-owned storage setup on Amazon S3 for Enterprise Frontier Safeguards (beta). In the bucket policy, it checks only the two statements that refuse other setups' IAM roles. For the KMS key, it only confirms that Anthropic can use the key through Amazon S3; the key's policy and settings, such as rotation, go unchecked. It doesn't check the S3 Inventory configurations either. With your own tooling, compare these parts with the CloudFormation template yourself.